**Need about 200k tokens in a single response. Currently on Claude Opus 4.5. Options?**

Claude Opus 4.5 won't get you there. Its 64K max output is the synchronous Messages API limit, and it isn't on the list of models with extended batch output.

That extended output is a beta feature of the Message Batches API: with the `output-300k-2026-03-24` beta header, supported models produce up to 300k output tokens. The supported models are:

- Claude Opus 5.5, Opus 5, Opus 4.8, Opus 4.7 and Opus 4.6
- Claude Sonnet 5.5, Sonnet 5 and Sonnet 4.6
- Claude Haiku 5.5

A 200k-token response therefore calls for one of these models, a batch request and the header. Claude Opus 4.5 is also deprecated, retiring January 22, 2027.